# Federation issuers and federation rules compared: create, list, get and update

The Claude API's beta organization reference has two top-level Federation resources, federation issuers and federation rules. Their create, list, get and update operations follow one pattern, and only the resource name in the path and the ID parameter differ.

| Operation | Method | Federation issuer path | Federation rule path |
|---|---|---|---|
| Create | POST | `/v1/organizations/federation_issuers` | `/v1/organizations/federation_rules` |
| List | GET | `/v1/organizations/federation_issuers` | `/v1/organizations/federation_rules` |
| Get | GET | `/v1/organizations/federation_issuers/{federation_issuer_id}` | `/v1/organizations/federation_rules/{federation_rule_id}` |
| Update | POST | `/v1/organizations/federation_issuers/{federation_issuer_id}` | `/v1/organizations/federation_rules/{federation_rule_id}` |

**What the two share.** Each resource has a collection path with no ID and an item path that ends in an ID. On the collection path, POST creates a new object and GET returns the list. On the item path, GET retrieves the one object and POST updates it. POST therefore means two different things depending on the path: without an ID it creates, and with an ID at the end it updates.

**Where they differ.** Issuer calls use the segment `federation_issuers` and identify one issuer by `federation_issuer_id`. Rule calls use the segment `federation_rules` and identify one rule by `federation_rule_id`.

**Credentials.** All eight combinations in the table need an OAuth access token with the `org:admin` scope. An Admin API key is not accepted for any of them, including the GET requests that list or retrieve issuers and rules.